An open-source maintainer named Oluwaseun receives a contributed agent for his Claude Code plugin. Its instructions begin with a list of duties and never show a case in which the agent should run. He wants a reference for how the opening of those instructions is laid out.

The AI-Assisted Agent Generation Template in Anthropic's plugin-dev plugin gives one. The agent's instructions are the `systemPrompt` field of the JSON that Claude generates. Written out as Markdown, the pattern is:

```markdown
You are...

## When to invoke

- **[Scenario A].** [Description]
- **[Scenario B].** [Description]

**Your Core Responsibilities:**...
```

It opens with "You are...", then has a "## When to invoke" section of prose bullets, each a bolded scenario name followed by a description. "Your Core Responsibilities" comes next. The agent's `whenToUse` text points readers to that scenario section, so Oluwaseun asks the contributor to add it.